A leftover `ANTHROPIC_API_KEY` environment variable takes precedence over `ANTHROPIC_AUTH_TOKEN` in the `ant` CLI and in every Anthropic SDK (Python, TypeScript, C#, Go, Java, PHP, Ruby, Rust). For customer-owned storage on Google Cloud Storage, part of Enterprise Frontier Safeguards (beta), that is the wrong credential: these Admin API requests require an access token with the `org:admin` scope. While both variables are set, the requests carry the API key. Clear it first:

```bash
unset ANTHROPIC_API_KEY
```